**Q: Experienced with the Anthropic Python SDK, new to Skills. What's a quick way to see what Claude said, which tools appear in the reply, and how many tokens it used?**

Loop over `response.content` and branch on each block's `type`, as the Claude Cookbook tutorial "Introduction to Claude Skills" (October 14, 2025) does for its beta `client.beta.messages.create()` call with the `xlsx` Excel skill. For `"text"` blocks it prints `content.text`, and for `"tool_use"` blocks it prints `content.name` and the first 200 characters of `content.input`. Token counts come from `usage.input_tokens` and `usage.output_tokens` on the response.

```python
for content in excel_response.content:
    if content.type == "text":
        print(content.text)
    elif content.type == "tool_use":
        print(f"Tool: {content.name}")
        if hasattr(content, "input"):
            print(f"Input preview: {str(content.input)[:200]}...")

print(f"Input: {excel_response.usage.input_tokens}")
print(f"Output: {excel_response.usage.output_tokens}")
```